The Microsoft 365 connector for Claude shows different things to different people in a shared chat. The user who requested the chat can see both the tool call results, meaning the data the connector's tools returned from a work or school account, and Claude's response that incorporates the data. Other users shared on the chat can see only Claude's response. Members of the organization may also be able to open Microsoft 365 files that Claude gave the user in the chat.